`client.beta().organization().service_accounts()` is the Anthropic Rust SDK's beta resource for an organization's service accounts. `create(ServiceAccountCreateParams)` calls `POST /v1/organizations/service_accounts`. `retrieve(ServiceAccountRetrieveParams)` sends a GET and `update(ServiceAccountUpdateParams)` sends a POST to `/v1/organizations/service_accounts/{service_account_id}`. All three return `BetaServiceAccount` once awaited. `list(ServiceAccountListParams)` calls `GET /v1/organizations/service_accounts` and returns `Page<BetaServiceAccount>`.

```rust
// params is a ServiceAccountUpdateParams; returns BetaServiceAccount
client.beta().organization().service_accounts().update(params).await
```